A Model Context Protocol (MCP) client that receives a link from a server has to leave it unopened until the user explicitly agrees. The complete address must be displayed first so that the user can examine it, and automatic fetching in advance is prohibited for both the page and its metadata. All three points are MUST-level requirements in the MCP 2026-07-28 specification, and they apply to handling URL mode elicitation requests, in which a server points the user to an external URL.